`opusplan`, the Claude Code alias that plans with Opus and executes with Sonnet, adjusts when the `availableModels` allowlist blocks the Opus version it would plan with. On the Anthropic API and Claude Platform on AWS, plan mode then uses the newest allowed Opus version, as long as the list also allows your default Sonnet version. For example, this `availableModels` list makes plan mode use Opus 4.6:

```json
["sonnet", "claude-opus-4-6"]
```

If no version qualifies, plan mode uses Sonnet.